**Who actually does the work inside a workflow run in Claude Managed Agents? Where do those agents come from?**

From two places, both set under `workflows` in the `multiagent_20261001` block (beta header `managed-agents-2026-04-01`; not accepted on Amazon Bedrock). A workflow is the program that the agent writes to run many agents in phases.

First, it can run agents that you already created and named in `workflows.predefined_agents`. That list holds up to 20 entries, written in the same forms as `subagents.predefined_agents`. Second, it can define agents of its own, as long as `workflows.inline_agents` stays at its default, `{"type": "enabled"}`.

The roster, meaning `subagents.predefined_agents`, is not a source. A workflow doesn't use it, so an agent that should take part in runs has to be listed under `workflows`, even if it is already on the roster.